**I'm documenting our integration for new hires. How many ways does the Claude API give us, as the app's operator, to instruct the model?**

List two. One is the top-level `system` parameter of the request, which holds the system prompt. The other is an entry of the form `{"role": "system", ...}` placed inside the `messages` list, known as a mid-conversation system message. That second route is intended for operator instructions that turn up after the conversation has begun, such as a mode switch or injected state. Add two cautions to your notes. It works only on models that support it, and an unsupported model answers with a 400 error. It also cannot be `messages[0]`, so it doesn't replace top-level `system` for opening instructions.